"Anthropic's approach to teaching and learning AI" is a post that Anthropic published on August 20, 2026. It explains why the company was launching Claude Academy and how Anthropic's own approach to teaching and learning influenced the product's development. Claude Academy gives users the educational tools they need to learn how to use AI effectively. The post describes how Anthropic designs AI instruction and scales it to millions of learners worldwide through Claude Academy.